**5MB and 10MB: which upload limit applied where**

A 7MB file fit within one of Claude's upload limits and exceeded the other, going by the numbers in the Claude Cookbook guide to retrieval augmented generation (RAG) of July 2, 2024. The larger allowance, 10MB, belonged to claude.ai. The smaller one, 5MB, applied to files sent through the Claude API. These were the file size limits as the guide's evaluation stated them at that time.